While drafting a conference plan in the Claude Desktop app, an office coordinator named Hana reaches the part she dislikes: switching to the browser, finding the venue's inquiry form, and typing in the details she has just worked out with Claude.

Claude in Chrome, the browser extension for paid plans, lets Claude do that part. Claude Desktop can control browser actions from Chat, Claude Cowork, and Claude Code. When a chat, task, or session touches a website, Claude can open the browser directly in Google Chrome and click, type, and fill out forms the way a person would. Hana doesn't have to switch windows.

She first connects the extension in the desktop app's Settings, then enables it in the chat's "Connectors" drop-down, where it is off by default. Claude acts on her behalf on the site, which remains risky despite Anthropic's safety classifiers.